# Worked example: reading the response from Archive a Credential

The Claude API's beta endpoint for archiving a credential in a vault answers with a `BetaManagedAgentsCredential` object, which represents a stored credential. Anthropic's sample 200 response looks like this:

```json
{
  "id": "vcrd_011CZkZEMt8gZan2iYPQfSkw",
  "archived_at": null,
  "auth": {
    "mcp_server_url": "https://example-server.modelcontextprotocol.io/sse",
    "type": "static_bearer"
  },
  "created_at": "2026-03-15T10:00:00Z",
  "metadata": {
    "environment": "production"
  },
  "type": "vault_credential",
  "updated_at": "2026-03-15T10:00:00Z",
  "vault_id": "vlt_011CZkZDLs7fYzm1hXNPeRjv",
  "display_name": "Example credential"
}
```

**What kind of object is it?** The top-level `type` is `"vault_credential"`.

**Which identifier is which?** The `id` names the credential and begins here with `vcrd_`. The `vault_id` names the vault that holds it and begins here with `vlt_`.

**What do the time fields show?** The sample has three: `created_at`, `updated_at` and `archived_at`. The first two hold timestamps, and `archived_at` is `null` in this sample.

**How is the credential labeled?** `display_name` holds the text "Example credential", and `metadata` holds one entry that sets `environment` to `production`.

**What does `auth` contain?** The nested object has its own `type`, `"static_bearer"`, which is separate from the top-level `type`. It also has `mcp_server_url`, the address of an MCP (Model Context Protocol) server, here `https://example-server.modelcontextprotocol.io/sse`.

**Where is the secret?** It is absent. The `auth` object holds only those two fields in the sample, since sensitive fields of a credential are never returned in responses.